Claude for Word is Anthropic's add-in that brings Claude into Microsoft Word, generally available on Pro, Max, Team, and Enterprise plans. One of its best practices is to always review tracked changes before accepting them. In tracked changes mode, every edit from Claude arrives as a revision that you can accept or reject in Word's native review pane. Read each revision there before you accept it.